Pictures and graphics stored as .png, .jpg or .jpeg files, along with .gif, .svg and .webp files, are the examples that Anthropic gives of common image formats. A person who wants help with such a file can bring it to Claude, because Anthropic's Claude product overview page includes images in these formats among the file types that Claude can understand.